An environment's own list of hosts has no effect on self-hosted Claude Managed Agents 0.18.0 and earlier, and neither do changes to what a role may do. Those releases ignore both. When you roll back to one of them, editing the old configuration files isn't the place to keep these limits. Enforce them outside the deployment's files, in your firewall or your identity provider.